Grants that the Terraform setup file gives Anthropic on a customer-owned Google Cloud bucket outlast the final write in Enterprise Frontier Safeguards (EFS, in beta). Anthropic still uses them to read what's stored and to delete what has expired, so leave them in place when new objects stop. Stop any pipeline from applying the file, because a `terraform apply` creates the grants again. Next, talk to your Anthropic account team and wait for their answer. Remove the grants only after the team confirms that Anthropic has stopped using the bucket.